An IT consultant, Henrike, pastes a workspace ID from an old ticket to check which telemetry exports apply to it, and the Claude API returns an empty `data` array. That puzzles her, because she knows the client's organization has a destination that covers every workspace.

The likely cause is the ID. In List Telemetry Destinations (`GET /v1/organizations/telemetry_destinations`, a beta organization endpoint), the `workspace_ids[]` filter considers only IDs of the organization's own workspaces. An ID that isn't one of them doesn't match any destination, not even one whose `workspaces.type` is `all`. A mistyped `wrkspc_...` value, or one copied from a different client's organization, falls under that rule.

Henrike should verify the ID and retry. Repeating the request without `workspace_ids[]` also shows her the organization's destinations unfiltered, including the one of type `all`.